**Q: What data do I get after my plugin is published in the Claude directory?**

Anthropic's September 25, 2026 announcement of the directory submission portal describes two kinds of analytics for a live plugin.

Usage analytics show installs, broken down by product surface and by version. These are meant to help you prioritize fixes and features for your users.

On the discovery side, you see how often your listing is viewed and which searches lead people to it. You can use that information to refine the listing and reach new users. Both kinds become available once the plugin is live.